**Two things about claude-api skill evals: my result rows use different field names, and I'd like a diff shown on a page. Where do I start?**

Both are covered by the report schema reference in the skill's `shared/evals/report/` directory. It defines the fields, so check your rows against it when they come out in a nonstandard shape. Writing a custom adapter is a feature of the full viewer (`build-report.mjs`) only; the lite builder, `build-report-lite.mjs`, doesn't support one.

For the diff, follow the part of that reference titled "Pages beyond `report.html`". It governs extras such as a chart, an on-page diff or a dashboard. Any such page is built when someone asks for it and sits beside the main deliverable, never in its place.